**If the attestation shows no comment, there's nothing to lose by clearing it. Correct?**

Incorrect. On the Security posture page in claude.ai, clearing an attestation deletes its comment even when you cannot see that comment, and the deletion cannot be undone. A comment may be hidden by your organization's data-handling settings, or it may have failed to load.

Clearing has further effects. It ends an attestation that is still in effect, and afterward the page does not always offer a way to attest on that control again.

The record won't reveal the loss either. The Activity Feed logs the clear, but the activity does not indicate that a comment was deleted along with the attestation.